Team and Enterprise organizations were still in the rollout stage at the moment when Pro, Max, and Ultra plans received general availability of a feature in Claude and Claude Code, according to Anthropic's Claude changelog. The feature lets a Model Context Protocol (MCP) server interrupt a call with a form or a link for the user, provided the server supports it. Its name is MCP elicitation.